**Task and run counts in a before-and-after latency result**

A before-and-after result for a Claude API latency change sets the current setup's measurements beside the changed setup's. Along with those measurements, it states how many tasks and how many runs stand behind them. When only one run was made, the result is indicative, and the report says so in plain terms.